**An old request shape in an inherited codebase**

A developer takes over a recipe-planning app in which Claude calls tools on a remote pantry server. The requests look unlike current examples, because the tool settings sit inside the server definition:

```json
{
  "mcp_servers": [
    {
      "type": "url",
      "url": "https://mcp.example.com/sse",
      "name": "pantry",
      "authorization_token": "YOUR_TOKEN",
      "tool_configuration": {
        "enabled": true,
        "allowed_tools": ["list_items", "add_item"]
      }
    }
  ]
}
```

This is the `mcp-client-2025-04-04` version of the MCP connector, the beta Messages API feature that reaches remote Model Context Protocol (MCP) servers without a separate client. In that version, each `mcp_servers` entry could hold a `tool_configuration` object with a boolean `enabled` and an array `allowed_tools`.

That version is deprecated, and the migration target is the beta header `mcp-client-2025-11-20`. There, an MCPToolset (an object with `"type": "mcp_toolset"`) in the request's `tools` array takes over the job of `tool_configuration`.